A tech lead has several helper agents working in the background of her Claude Code session, all searching a monorepo on a premise she just learned is false. One of them is even waiting for her to approve an action. She wants all of them halted at once.

The shortcut is `Ctrl+X Ctrl+K`, which stops every running background subagent in the current session. Claude Code requires confirmation: she presses the sequence twice within 3 seconds. She does not have to answer the waiting request first, because the shortcut works while a background subagent's permission prompt is open.

It carries a side effect she should know beforehand. The same keystroke turns off artifact auto-replies, and they stay off for the rest of that session.